A ticketing gateway that grants access per agent needs to know which agent is calling. A self-hosted Claude Managed Agents server can tell it by signing a fresh JWT that names the agent for each tool listing or tool call, and sending `Authorization: Bearer <token>` where a vault credential would otherwise go. The `auth` field in the agent's `mcp_servers` entry turns this on:

```yaml
mcp_servers:
  - type: url
    name: tickets
    url: https://mcp-gateway.example.com/tickets
    auth:
      type: agent_token
      audience: https://mcp-gateway.example.com
```

The `audience` value names the receiver of the token.